**Escalation in the commercial-legal cold-start interview**

The commercial-legal plugin in Anthropic's claude-for-legal GitHub repository includes a skill called cold-start-interview, which interviews a contracts team and writes its practice profile, the document that every skill in the plugin reads. Part 3 of the interview covers escalation and takes about 1-2 minutes.

The skill tells Claude to begin by asking for a document the team already has: an escalation matrix, an approval thresholds document or a delegation of authority. The preferred version is the one set at the team or department level. It serves as the baseline, and the user's personal overrides are asked about separately. When such a document is shared, Claude is to extract the matrix directly, confirm anything ambiguous and skip the escalation questions.

Without a document, the questions proceed. The first concerns approval levels, meaning who signs off when a review turns up a term above playbook (a higher limitation-of-liability cap, or an indemnity structure outside the team's fallbacks), a risk that needs a second opinion, or a decision above the user's authority. A name is an acceptable answer, as is a role such as the GC (general counsel), the boss or the deal partner. The user may also say "I decide myself."

The interview then asks what triggers an escalation regardless of dollar value. It lists three typical answers: unlimited liability, IP assignment to the counterparty, and anything on the playbook's "never accept" list. It also asks how people escalate today (Slack, email, a ticket, a standing meeting) and what turnaround is realistic (same day, 24 hours, end of week).

If no matrix was uploaded, Claude closes Part 3 by offering to write the answers up as a standalone escalation matrix that the team can circulate, post on the wiki or hand to someone new.